Schoolteacher Imani won't need Claude to read her district mail and files over the summer break, so she wants to cut the link. She hesitates because getting IT's approval took a while the first time, and she plans to use it again in September.

Claude's Microsoft 365 connector can be switched off in two steps:

1. Find Microsoft 365 in the connected services.
2. Click "Disconnect."

Disconnecting removes Claude's access to her Microsoft 365 data. For a work or school account like hers, reconnecting later doesn't require admin reapproval, as long as the admin's consent is still active. That consent is the one-time approval that a Microsoft Entra Global Administrator grants for the tenant. If it remains in place in September, Imani can reconnect without a new request to IT.